**Claude Meetings: a timeline as of November 2026**

**November 12, 2026.** Anthropic introduced Claude Meetings in beta. With it, Claude can join a video call as a visible participant, follow what is said and start on work before the meeting ends. On that date the rollout was beginning on Team and Enterprise plans, and the supported video platform was Google Meet.

**For the length of the beta.** Two conditions are tied to the beta period. The first concerns access: some organizations cannot use the product, among them those with customer-managed encryption keys (CMEK), zero data retention (ZDR) or HIPAA-ready configuration. The second concerns cost: on Team and Enterprise plans, Claude's notes, transcripts and in-call answers are free. An answer that uses a connected tool is the exception and counts toward the plan's usage.

**Through February 10, 2027.** The docs, whiteboards and other artifacts that Claude makes in a call are free up to and including this date.

**Announced as coming, with no date given.** Anthropic said support for other video conferencing platforms was coming soon. It also said it was working with partners like Gong, Attention, Granola, Fireflies.ai, Otter and Plaud, so that users would soon be able to send a meeting's transcript to tools their team already uses.